The config file of a wine-club recommendation app holds a dozen IDs for the agent, its skills, its stored credentials, and its memory of member tastes. The developer points the client at the company's new self-hosted Claude Managed Agents server, leaves the IDs as they are, and finds that nothing they refer to exists there.

Those IDs belong to the hosted service. A self-hosted server has its own database and starts empty, and it can't import resources or past sessions from hosted Claude Managed Agents. The state has to be rebuilt:

1. Create the agents, skills, vault credentials, and memory stores again on the self-hosted server.
2. Collect the IDs of the new resources.
3. Replace the old IDs in the client.

Earlier sessions from the hosted service can't be brought over, so the app shouldn't expect to find them on the new server.